Paying for Claude through AWS does not by itself make AWS the processor of inference data. With Claude Platform on AWS, AWS supplies authentication, IAM access control and AWS Marketplace billing, and it processes billing and identity metadata. Anthropic runs the service and acts as data processor for what goes into and comes out of the model. An organization that can accept no data processor other than AWS therefore needs the AWS-operated alternative, which is Claude in Amazon Bedrock (`bedrock-mantle`).